A physician assistant's note mentions a scan scheduled for next month, quotes last week's lab values, and describes steps that belong to a surgery's bundled payment. The practice owner worries that all three could end up on today's bill.

The procedure-coding skill from Anthropic's anthropics/healthcare repository names these three kinds of entry as exclusions. When Claude builds the list of billable services for an encounter, the skill tells it to leave off services that were planned but not performed, results referenced from a prior date, and items already bundled into a procedure's global package. The list is meant to hold only distinct billable services performed at this encounter.

So the scheduled scan stays off because it has not happened, last week's values stay off because they come from an earlier date, and the surgical steps stay off because the global package already includes them.